**The `bundle_domain` object in Claude Tag API responses**

`bundle_domain` is the `type` value of every domain entry returned by the Claude Tag API (beta, Claude Enterprise organizations only). A domain entry allows or blocks matching requests for a Bundle. The returned object holds `match` and `action`, and also:

- `id`: the entry's ID, starting with `apr_`.
- `bundle_id`: the ID of the Bundle.
- `read_only`: a Boolean, `true` for a read-only entry.
- `created_at` and `updated_at`: RFC 3339 timestamps for when the entry was added and last changed.